**I heard someone at Anthropic got their weekly reporting down to five minutes with Claude Cowork. Is that true, and what's left for them to do?**

That matches what Austin Lau, Anthropic's growth marketing lead, reported in June 2026. Scheduling in Claude Cowork, the Claude desktop app's workspace for handing tasks to Claude, runs his Google Search Console reporting automatically every week. By his account the job used to take about 30 minutes a week and now takes five. Those five minutes go to the part that needs his judgement, which he describes as filling in missing context and workshopping the callouts. The figures describe his own workflow, in an article that presents his opinions, usage patterns and advice.